**Q: I assumed the document type was just an input format. If the text is identical, won't the citations be identical too?**

They won't. In the Claude API citations feature, the choice of document type affects citation behavior and granularity. The Claude Cookbook's citations notebook, which uses `claude-sonnet-5-5`, demonstrates this by sending the same help center articles for a made-up company, PetWorld, in two ways.

Sent as plain text documents, the articles are automatically chunked into sentences and cited at sentence level, in the char location format. Sent as custom content documents, where the developer defines the chunks and here makes each article a single chunk, they are cited as whole articles, in the content block location format. Pick the type according to how large you want each cited passage to be.